A finance manager at a software firm complains that every small number she needs means filing a ticket with the analysts, even though the analysts already have an accurate AI assistant in their coding tools. She wonders why she can't simply ask it in chat.

Anthropic faced a similar gap and built its internal data analytics agent in Slack on Claude Tag, which was in public beta as of August 2026. Anyone at Anthropic can put data-related questions to the agent and get answers backed by the same governed definitions that the company's analysts use. Anthropic's data team found, however, that making an agent accurate and deploying it where non-analysts can use it "turned out to be quite different motions." Its lessons on deployment concerned distribution, permissions, freshness and observability.